**When tidy output hides problems**

An agent asked for a cited brief tends to return a neat document with footnotes, yet one topic may be covered thinly, a quotation may not match the page it came from, or a press release may stand in for the original filing. Catching these by hand means reading, spotting the issue and re-prompting. Most of that feedback could have been written before the agent began. Writing it up front as a rubric, and letting a grader agent apply it, is what Outcomes does in Claude Managed Agents (beta).